**Comparison: the two owner approvals in the ticket-deflector refund example**

The ticket-deflector skill belongs to Anthropic's Small Business plugin (GitHub repository anthropics/knowledge-work-plugins). Its file `reference/examples/respond-refund-request.md` walks through an invented case: an owner forwards a customer's demand for a full refund on a damaged product and says "answer this customer." The owner is asked for approval twice, and the two requests cover different things.

**The first approval covers the words.** Claude presents a draft reply for review. The draft is short and does four jobs: it apologizes for the damaged product, gives the exact amount of the full refund (USD 64.00), tells the customer to expect the money on the original payment method within 3–5 business days, and thanks her. It is signed with the owner's name. In the example, the owner approves it without edits.

**The second approval covers the money.** Although the approved draft says that a refund is being issued, accepting the draft does not issue it. Claude asks a distinct question:

> "Issue refund of USD 64.00 to Sarah M. (sarah.m@email.com) for transaction PP-3847-XXXX? Reply Y to proceed."

This prompt names the amount, the customer's name and email address, and the transaction ID. The refund is issued via PayPal only after the owner answers Y.

**How they differ.** The draft approval is Step 5 and concerns a message addressed to the customer. The refund approval is Step 6 and concerns a payment, identified by its transaction ID. Both come before Step 7, where the reply is sent.